For months, a ferry operator's timetable assistant has reached Claude through hand-written HTTP code in Java, and the team is tired of maintaining it. The backend builds with Maven, while a small prototype next to it builds with Gradle.

The Anthropic Java SDK, the Java library for the Claude API, replaces the hand-written layer, and one set of coordinates serves both builds: group `com.anthropic`, artifact `anthropic-java`, version `3.24.0`.

The Maven backend declares it in XML:

```xml
<dependency>
    <groupId>com.anthropic</groupId>
    <artifactId>anthropic-java</artifactId>
    <version>3.24.0</version>
</dependency>
```

The Gradle prototype needs a single line:

```groovy
implementation("com.anthropic:anthropic-java:3.24.0")
```

If the operator later reaches Claude through a cloud platform, the matching platform artifact, such as `anthropic-java-bedrock`, is added beside `anthropic-java` at the same version.